The leaked-token steps for an MCP tunnel in Claude Enterprise come in a fixed order. First the token is revoked, then the tunnel's certificates and tokens are checked, and finally new connect tokens are deployed. That final step applies only if the leaked credential was a connect token. The steps are written for one kind of exposed token, either setup or connect.